**First time using Claude Cowork for design QA. How do I give Claude my screenshots and tokens, and where does the report end up?**

Set a working folder. Drag the files for the review into one folder on your machine: production screenshots, the PR diffs you're reviewing, your tokens file and the component inventory. Then give Claude access to that folder in the Claude desktop app. A folder named `Design-QA / Sprint-42` might hold files such as these:

```
prod-settings-billing.png
pr-4821-billing-panel.diff
tokens.json
```

Claude reads from the folder, and it writes the drift report, which lists where screens and PRs depart from the design system, back into the same folder.